**Removing a finished Claude Message Batch with gcloud credentials**

To remove a Claude Message Batch using gcloud application-default credentials, pass the output of `gcloud auth application-default print-access-token` as the bearer token. The workspace ID is written into the URL path next to the project, under `locations/global`. Deletion requires that processing has finished, and a running batch needs canceling first. This is the Delete a Message Batch request on Google Cloud (Anthropic managed):

```bash
curl https://claude.googleapis.com/v1/projects/$ANTHROPIC_GOOGLE_CLOUD_PROJECT/locations/global/workspaces/$ANTHROPIC_GOOGLE_CLOUD_WORKSPACE_ID/invoke/v1/messages/batches/$MESSAGE_BATCH_ID \
    -X DELETE -H 'anthropic-version: 2026-10-21' \
    -H "Authorization: Bearer $(gcloud auth application-default print-access-token)"
```